The pipeline at a robotics lab prints "done" after every attempt to update the tools that Claude can use in Slack. One morning a researcher finds that a plugin added the night before isn't available, because the script never checked whether its request succeeded.

The script edits a Claude Tag Bundle, a named set of access to an organization's tools for Claude Tag, which is Claude working as a teammate in Slack. The Claude Tag API (beta, Claude Enterprise organizations only) changes a Bundle's instructions, GitHub repositories, loaded plugins, service credentials, and allowed or blocked domains. It doesn't accept every change. Bundles have rules and limits, and these determine whether the API accepts or refuses a given change.

The developer should treat refusal as a possible outcome of any Bundle update, report it instead of printing success, and compare the refused change with the Bundle rules and limits.